Kenji runs his main conversation on Opus and hands pull requests to a reviewer that he pinned to Haiku. The reviewer starts helpers of its own, and Kenji assumed those would use Opus. They run on Haiku.

In Claude Code, a subagent started by another subagent is a nested subagent, and by default it takes the model of its parent, the one that spawned it. When Kenji's Haiku reviewer does the spawning, these all run on Haiku by default: a subagent with `model: inherit` or with no `model` field, the built-in Explore, Plan, and general-purpose subagents, and a fork.

For the one helper that should use a different model, he sets its `model` field:

```yaml
---
name: logic-auditor
description: Examines tricky logic the reviewer flags
model: opus
---
```